**Reading and Writing Webinars with Zoom's Classic OAuth Scopes**

An OAuth scope is a named permission that an app holds when it calls an API. The partner-built Zoom plugin in Anthropic's knowledge-work-plugins repository includes a reference of Zoom's classic scopes in its oauth skill (`skills/oauth/references/classic-scopes.md`), which gives each scope a description and a list of associated APIs.

Two scopes are for viewing webinars. The reference describes `webinar:read` as "View your webinars" and `webinar:read:admin` as "View all user Webinars". Their API lists are identical, with 19 entries each.

Fourteen of the 19 concern webinars and their setup. They are List webinars, Get a webinar, Get webinar's token, List webinar registrants, Get a webinar registrant, List registration questions, List panelists, List a webinar's polls, Get a webinar poll, Get a webinar survey, List webinar templates, Get webinar's session branding, Get webinar tracking sources and Get live stream details.

The remaining five concern attendance and past webinars: List past webinar instances, List past webinar poll results, List Q&As of a past webinar, List webinar participants and Get webinar absentees.

A second pair is for making changes. `webinar:write` carries the description "View and manage your webinars", and `webinar:write:admin` carries "View and manage all user Webinars". These two also share one list, this time of 30 APIs. Although both descriptions begin with the word "View", no Get or List API appears among the 30. Retrieval APIs such as List webinars and Get a webinar are listed under the read scopes and not under the write scopes.